`ant beta:sessions connect` follows a self-hosted Claude Managed Agents session in the terminal when you pass it the session's ID:

```bash
ant beta:sessions connect sesn_011CZkZAtmR3yMPDzynEDxu7
```

The browser alternative is the console on your server: select **Sessions**, then the session. Either view displays the session's status. The console has a visibility limit, because sessions that were started with the server API key are listed there for administrators only.